**`file_upload` inputs: a reference target plus files**

`file_upload` places files straight onto an `<input type="file">` element, an approach more reliable than driving a native file chooser. It is an optional, disabled-by-default member of the Claude API's browser use tool (`browser_toolset_20260801`). Its `target` accepts only an element reference, because the call depends on the element's identity. The files come from `paths`, `document_ids`, or both.

```json
{
  "type": "tool_use",
  "id": "toolu_01N7gVzFEfZjLjgsYwnrPgrF",
  "name": "file_upload",
  "toolset_name": "browser",
  "input": {
    "target": { "type": "ref", "ref": "ref_12" },
    "paths": ["/home/user/uploads/summary.pdf"],
    "tab_id": "tab-2"
  }
}
```